**Two of us disagree about which Claude effort setting our ticket-triage call needs. How do we settle it with data?**

Run an effort sweep. Effort is the Claude API setting that controls how many tokens Claude spends on a response, and a sweep sends one identical prompt at every level while nothing else changes. For each call, record output tokens, thinking tokens and elapsed time, then put the rows side by side.

Use real triage tickets as the prompts, and read what Claude wrote at each level, since the counts alone don't show whether an answer is good. Runs vary, so repeat the sweep across many tickets and compare averages. If your model lacks one of the levels, drop that level from the sweep.